Moderators of a gardening forum rely on a Claude API check that marks comments as spam or legitimate. The developer tracks a single number, accuracy. It can't tell her whether the errors are missed spam or genuine gardeners being blocked.

Her eval is classification-style and contains both positives (spam) and negatives (legitimate comments). In that situation, precision, recall and specificity are preferable to accuracy alone:

- Precision: of the comments flagged as spam, the share that really were spam.
- Recall: of the real spam, the share that was flagged.
- Specificity: of the legitimate comments, the share that was correctly left alone.

She should compute all three from the same graded results. Low recall points to spam slipping through, while low precision or specificity points to ordinary posts being caught.